# Preflight checklist for a first Claude Admin API script that touches admins

Run through these checks before writing code that manages organization admins with the Claude Admin API.

1. **Identify the organization type.** The Admin API serves Claude Console organizations and Claude Enterprise (claude.ai) organizations. It isn't available on the claude.ai Team plan.

2. **Match the admin key to the type.** A Console organization can use a Console Admin API key. An Enterprise organization uses an Enterprise Admin API key instead, created in claude.ai.

3. **Check your role in a Console organization.** Only someone with the `admin` organization role can create a Console Admin API key or sign in with the `org:admin` scope.

4. **Confirm where the credential points.** The `/v1/organizations/me` endpoint returns the organization that a credential belongs to, and it applies to both organization types. With the Python SDK:

```python
import anthropic

client = anthropic.Anthropic()

organization = client.organization.retrieve()

print(f"id: {organization.id}")
print(f"name: {organization.name}")
```

5. **Decide whether admin removal belongs in the script.** For a Console organization it can, provided the script sends the right credential. Plan for an exception: in a few Console organizations the request comes back with a 400 error regardless of the credential. For an Enterprise organization it can't, because the API doesn't remove Enterprise admins.

6. **Write down the manual route for Enterprise.** Whoever runs the script needs to know that Enterprise admins are removed in claude.ai organization settings at https://claude.ai/admin-settings.

7. **Verify each removal.** A failed request leaves the person's access in place, so check the result of every call that removes access.